**Scaling AI begins with workforce capability**

Anthropic's Enterprise AI Transformation Guide devotes its third step, "Scale impact" (Chapter 04), to the point at which an organization has run successful AI pilots and wants change across the whole enterprise. The guide names three requirements for that move: structured training programs, dedicated centers of excellence (specialized teams that sustain and expand AI capabilities), and governance that scales with adoption.

On training, the guide's central argument is that copying a pilot's success elsewhere is not enough. Capability has to be built at every level of the organization. For that reason it asks leaders to stop thinking of training as checkbox compliance and to treat it as a strategic opportunity to upskill the workforce for an AI-augmented future.

A single curriculum does not serve everyone, in the guide's view, because different audiences need dramatically different learning journeys. It gives three examples.

Executives do not have to master prompt engineering. What they need is strategic context, so that they can make sound investment decisions and understand competitive implications.

Managers hold what the guide calls the critical middle ground. Their part is to translate strategy into daily practice.

Power users, whom the guide describes as an organization's AI champions, are the group for whom technical depth is appropriate. It says they deserve deep technical training in advanced features, the nuances of prompt engineering, and sophisticated troubleshooting.

Prompt engineering therefore appears at both ends of this scheme: as a skill that executives can leave unmastered, and as one that AI champions should study in detail.